Ana polishes eight test documents and reads Claude's output on each one with great care. She edits her prompt often, and each round of checking takes her an afternoon, so she has begun skipping it.

Two design rules from Claude Academy's Introduction to Evals course address this. An eval is a test that models take on cases, which are inputs paired with expected answers. First, automate the grading: the set will be run again and again, so everyday grading has to work without a person. Code can check exact values, and an LLM judge, a second model that checks answers, can take free-text sentences once she has hand-graded a sample. Second, favor volume over polish. For equal effort, many automatically graded cases tell Ana more than a few graded carefully by hand, so her afternoon is better spent adding cases.